**Q: Our Owner flipped on fast mode yesterday, but Claude in Slack feels the same. How do I make our #support channel fast by default?**

You can't make a channel fast by default. Allowing fast mode (faster output at a higher cost per token) only makes it available. Every Claude Tag session in Slack still starts at standard speed, and no per-channel setting starts sessions in fast mode.

It is turned on thread by thread. Any member who can message Claude in the channel can send this in the thread they want to speed up:

```
@Claude !fast
```

You don't need an admin for that step once the Owner has allowed fast mode. A new thread in #support begins at standard speed again until someone sends the command there.